Priya maintains a deployment plugin for her team's Claude Code setup, and it only works when a second plugin with shared shell helpers is present. For months she has pasted "install the helpers first" into every onboarding message, and new hires keep missing it.

A Claude Code marketplace can express this relationship directly. A marketplace is a catalog of plugins described in a `marketplace.json` file, and each plugin's entry in that file can declare dependencies on other plugins. The plugin being depended on doesn't have to live in the same catalog, because dependencies can also point at another marketplace's plugins. Priya can give the dependency a version range. Claude Code resolves such ranges against git tags that follow the `<plugin>--v<version>` convention, meaning the plugin's name, two hyphens, a `v`, and then the version.